**Do both model families handle rate limits the same way in 5.2?**

*I figured each new version gets a fresh rate limit. We run Fable and Mythos workloads, so is that true for both?*

It holds for Fable only. Claude Fable 5.2 has a rate limit of its own, separate from the combined limit that Claude Fable 5.1 and Claude Fable 5 share. Calls to `claude-fable-5-2` therefore don't count against that older shared limit.

Mythos works the other way. Claude Mythos 5.2, Claude Mythos 5.1, and Claude Mythos 5 all share one combined limit. If you run `claude-mythos-5-2` alongside an earlier Mythos model, plan for their traffic as a single total.